**Q: How does my MCP server find out that Claude couldn't display my form or link?**

It sees one of four things when Claude can't show an elicitation request (a form or link that a Model Context Protocol server sends during a tool call) on specification version 2026-07-28:

- No `elicitation` capability on the call.
- `cancel` or `decline` at once.
- `cancel` when the tool call times out.
- No second call.

There's one more case. Claude can cancel a request without showing it when earlier requests went unanswered while Claude was answering the same message from the person. A `cancel` or `decline` therefore doesn't always mean that someone saw your request.